**Decision Guide: Buying Claude Under Anthropic's GSA Agreement, as Announced October 27, 2026**

This guide walks a government buyer through four questions about the 40% Claude discount in Anthropic's agreement with the General Services Administration (GSA). The answers describe the terms as they stood at the announcement on October 27, 2026.

**1. Does the discount reach our level of government?**
Anthropic said that the discount extends to state, local, tribal, and territorial governments. A buyer in any of those four groups is named in the terms.

**2. Will we buy directly or through a cloud provider?**
The route determined the timing. Purchases made directly from Anthropic received the 40% discount as of the announcement. For purchases through cloud providers, Anthropic said that the discount would apply in the coming months. An agency that wanted the lower price on October 27, 2026 had to use the direct route.

**3. How much must we commit to spend?**
No minimum spend commitment binds agencies under this agreement. They can pay for the usage that they consume, and Anthropic said that this lets them start without a large upfront commitment.

**4. Is help with implementation available?**
At the time of the announcement it was still ahead. Anthropic said that a program to help government agencies implement Claude would follow in the coming weeks.

As an example, a territorial government deciding on the announcement date was eligible, could get the discount by buying directly from Anthropic, and faced no minimum spend. It would have had to wait for the implementation program and for discounted purchasing through a cloud provider.